**I added `-e ANTHROPIC_WORK_SECRET` to `docker run` in my `--on-work` script, but nothing arrives in the container. What's missing?**

Your script has to set that variable first. In Claude Managed Agents (beta), `ant beta:worker poll --on-work` doesn't set `ANTHROPIC_WORK_SECRET`. The claimed work item reaches your script as JSON on standard input, and the secret, a credential that Anthropic issues for that session, is in its `secret` field. Extract and export it before launching the container:

```bash
ANTHROPIC_WORK_SECRET="$(jq -r '.secret // empty')"
export ANTHROPIC_WORK_SECRET
```

These lines run on the machine where the poller runs, so `jq` must be installed on the poller host. Pass the secret only into the sandbox that serves that session, and never log it.